An endpoint can end up split between two keys. Picture one registered before your customer-managed encryption key took effect on the default workspace, and renamed afterward. The rename encrypts `name` and `description` with your key, but the signing secret remains under Anthropic's key until you replace it. For Claude API organization webhooks (beta), moving an older endpoint's values under your key therefore takes both an update and a replacement of the signing secret.